# How `allowedWorkspaceFolders` shapes a Claude Desktop migration to Claude Enterprise

An organization that runs Claude Desktop on a cloud provider such as Amazon Bedrock, a setup called Claude (third-party), can move its users to Claude Enterprise. Most cloud provider keys stop applying after the move. `allowedWorkspaceFolders` is an exception: it also applies in Claude Enterprise, where tasks open without folders outside the list, and it limits which folders the migration brings.

Where the list is stored matters. A list written in the policy or profile itself has this effect. A list that only a bootstrap server sends doesn't reach Claude Enterprise until an administrator copies it into the policy or profile.

Each kind of work treats an unlisted folder differently. A session arrives without it. A project receives a new, empty folder instead, inside the `Projects` folder of the Claude files folder. A project already directly inside that `Projects` folder keeps its folder, and a project that had none gets one there. Scheduled tasks and Code sessions keep their folders but can't work in an unlisted one.

The files themselves stay where they were. Editing or deleting the list afterward doesn't restore what the migration left out, so users must attach those folders again.

The list therefore has to be right before the configuration change. It should cover the folders that hold users' work without naming a home folder. It should include the Claude files folder, by default `~/Claude` or `~/Documents/Claude` on older installs, which Claude (third-party) shows in **Settings > Desktop app** under **Storage folder**. Otherwise sessions open without the project folders inside it. When the only entry relies on an environment variable such as `%OneDriveCommercial%` that is unset as Claude starts, Claude allows no folder and the migration treats every folder as unlisted.